**Anthropic C# SDK: purpose, installation and requirement**

Anthropic's SDK for C# lets .NET applications written in C# work with the Claude API through a convenient client library, and it includes `IChatClient` integration. Distribution is through NuGet under the package name `Anthropic`. Running this command adds it to a project:

```bash
dotnet add package Anthropic
```

The library's stated requirement is .NET Standard 2.0 or later, so the project needs to meet that level.